**Choosing the federation path with fewer AWS steps**

An EKS team can save two AWS configuration steps relative to the STS path when connecting a workload to the Claude API through Workload Identity Federation (WIF). Conditions apply: the workload must run inside a pod, the cluster needs an IAM OIDC provider enabled, and the team needs `kubectl` access to it. The pod then skips STS, and the Anthropic SDK reads an OIDC-compatible token from a file, using the mechanism that WIF with Kubernetes uses. This option is the EKS projected service-account token path.